**Q: Diff request: bedrock-runtime vs. Google-managed Google Cloud and Anthropic-hosted Foundry, for system messages inside a conversation. How far apart are the model lists?**

One model separates them: Claude Mythos 5. Claude Models on Google Cloud (Google managed) and Microsoft Foundry (hosted on Anthropic) share a thirteen-model list for mid-conversation system messages in the Messages API, the feature that lets you append a `role: "system"` message partway through `messages`. Amazon Bedrock (bedrock-runtime) lists twelve of those thirteen and leaves out only Claude Mythos 5. The two newer Mythos versions, Claude Mythos 5.2 and Claude Mythos 5.1, appear on all three platforms.

A second difference has nothing to do with models. On bedrock-runtime the feature is reachable through InvokeModel only, so Converse calls can't use it.